# Review comments: configuration change for a Claude apps gateway rollout

The change under review extends a Claude apps gateway to more teams using Claude Code and Claude Desktop. It edits the gateway configuration and the managed settings pushed to laptops.

**1. Raising `rate_limits` alone.** The description says pilot users hit `The gateway is limiting sign-in attempts right now` (older Claude Code versions showed `Request failed with status code 429`), and newcomers saw `Too many attempts` on the `/device` page. The limit is per IP, so check the audit events with `result: rate_limited` before merging. If they show the load balancer's address as `client_ip`, `listen.trusted_proxies` doesn't cover it and all developers count as one address. List the load balancer there first, provided it belongs there, and raise `rate_limits` only if developers still share a NAT or VPN egress address.

**2. No `desktop` key for Desktop users.** Neither the new team's policy nor the base layer has one. `/user/bootstrap` answers 404 when the matching policy lacks `desktop` or when no policy matches, and Claude Desktop then reports that it couldn't fetch its bootstrap configuration. Add the block to the matching policy or to the `match: {}` base layer. An empty block suffices:

```yaml
desktop: {}
```

**3. The edited `gatewayInternalNetworks` value.** Test this on one machine before wide deployment. If the value violates a validation rule, Claude Code's `/login` shows a message starting `gatewayInternalNetworks in managed settings` that says which rule, and the machine refuses new gateway sign-ins until it is fixed. The correction goes in the deployed managed settings source, followed by another `/login`.